`Anthropic::MessageCreateParams::ServiceTier::AUTO` is an example of a "tagged symbol," the form that enum values take in the Anthropic Ruby SDK. At runtime it is the primitive `:auto`. Sorbet reveals its type as `T.all(Anthropic::MessageCreateParams::ServiceTier, Symbol)`. The SDK uses this design because it has no dependency on `sorbet-runtime` and therefore cannot offer `T::Enum` instances.

```ruby
# :auto
puts(Anthropic::MessageCreateParams::ServiceTier::AUTO)

# Revealed type: `T.all(Anthropic::MessageCreateParams::ServiceTier, Symbol)`
T.reveal_type(Anthropic::MessageCreateParams::ServiceTier::AUTO)
```